A wholesaler's inventory service checks the tokens that agents present and bars one reporting agent from changing stock levels. The block compares the token's subject string with a hard-coded value. The agents run on self-hosted Claude Managed Agents 0.17.0, and an upgrade is planned.

That block would fail without warning. For upgrades from 0.17.0 or earlier, the new release writes the agent token's `sub` claim in a different format, so a deny rule written for the old format no longer matches and raises no error. The fix is to key the rule on the `agent_id` claim in place of `sub`. If the inventory service accepts tokens from more than one issuer, the rule should check the `iss` claim as well. The developer makes the change while the old release is still running.